**Finding when a streamed Claude reply starts and finishes**

To learn when thinking text begins, when answer text begins and when the reply ends, start a clock before sending, stream the request with the Anthropic Python SDK and watch for `content_block_delta` events. Only the first arrival of each kind is kept, and an empty thinking delta is ignored. Once the loop ends, `get_final_message()` supplies the whole message and a last clock reading gives time to last token (TTLT). The Claude Cookbook's latency optimization notebook of November 2, 2026 does this in a function named `timed_stream()`. Inside the open `stream`, with `marks` an empty dict and `start` the clock reading:

```python
for event in stream:
    if event.type == "content_block_delta":
        kind = event.delta.type.removesuffix("_delta")
        if kind == "text" or (kind == "thinking" and event.delta.thinking):
            marks.setdefault(kind, time.perf_counter() - start)
message = stream.get_final_message()
done = time.perf_counter() - start  # TTLT
```